Real-time quotes and historical market data can be requested in a conversation with Claude, and so can details of a brokerage account: its open orders, allocations, balances, positions and profit and loss (P&L). These questions are put in natural language after connecting an account through the Interactive Brokers (IBKR) integration in the Claude marketplace.